**I committed `remoteControlAtStartup: true` to our repo, but nobody's Claude Code sessions connect. What's wrong?**

Nothing is broken. For terminal sessions, Claude Code disregards a `true` for `remoteControlAtStartup` when it appears in project settings (`.claude/settings.json`) or local settings (`.claude/settings.local.json`). A checked-in file therefore can't switch on Remote Control auto-connect for everyone who opens the repository. A developer who wants it can set `true` in `~/.claude/settings.json` or turn on **Enable Remote Control for all sessions** in `/config`.

The opposite value does take effect in those repository files:

```json
{
  "remoteControlAtStartup": false
}
```

With that in place, auto-connect is off for that repository, and the `false` wins even when managed settings say `true`.